`general-comms.md`, a guide in Anthropic's internal-comms skill (GitHub repository anthropics/skills), gives Claude five general principles for writing internal company communications that don't fit the standard formats of 3P updates, newsletters or FAQs. They read: "Be clear and concise", "Use active voice", "Put the most important information first", "Include relevant links and references" and "Match the company's communication style".